**Q: Signatures and defaults for the `match` and `transform` hooks in MCP events? And why can't the SDK filter for me?**

Both hooks serve broadcast emit, where `server.emit()` names no subscription, in the non-normative SDK guidance of SEP-3415, the MCP Events Extension (created 2026-10-05).

- `match(ctx, event, arguments) -> bool` decides whether a subscription receives the event. Without it, all subscriptions for that event name do.
- `transform(ctx, event, arguments) -> event` shapes the payload, for example applying `redact_pii` or an `expand` argument. Without it, the event is delivered as emitted.

```python
@staticmethod
def match(ctx: Context, event: Event, arguments: dict) -> bool:
    sev = arguments.get("severity")
    return sev is None or event.data["severity"] == sev
```

In this Python example and in general, `ctx` carries the subscription's principal and request metadata. You define what arguments mean (filters, globs, transforms), so the SDK cannot evaluate them generically.